A sales analyst signed back in to the Claude add-in in Excel with a new gateway address from IT. His chat history is now empty, and he fears last month's forecasting conversations are gone.

Logging out of the Claude Office add-in doesn't delete conversations in Excel, PowerPoint or Word. They stop appearing in chat history when the user signs in with a different gateway URL, Microsoft Foundry resource, Google Cloud project or AWS account. The same thing happens when IT adds or removes a gateway in front of Foundry or Vertex AI.

His conversations reappear when he signs in with the earlier details again. Two cautions apply. Hidden conversations still count toward the 50 that each app keeps, and each log-out deletes saved Claude for Outlook conversations and writing style.